The verbatim rule in the tabular-review skill, from the corporate-legal plugin of Anthropic's claude-for-legal repository, sets conditions a sub-agent must meet before returning a cell with `state: answered`. The cell's `quote` must be a character-for-character copy of contiguous text from the reviewed document, retrievable at the cited `location`. Four practices are forbidden: composing a quote from a section heading plus expected boilerplate, paraphrasing and calling it verbatim, reconstructing from memory of how such clauses "usually" read, and ellipsis-stitching across non-contiguous text.